After an upgrade, Felix's report-summarizing agent stops as soon as it starts and prints a complaint about the data shape he supplied. Previously it ran to the end, though it returned paragraphs of text where he expected JSON, and he had patched around that with regular expressions.

Both symptoms point to one cause in the Claude Agent SDK's structured outputs feature, which returns validated JSON matching a schema: his schema isn't valid JSON Schema. An invalid schema fails the run at startup with an error naming the problem. Before v2.1.205, an invalid schema was silently ignored and the agent returned unstructured text.

Felix should read the startup error, correct the problem it names in the `schema` value of `outputFormat` (TypeScript) or `output_format` (Python), and run again. On success he reads the validated data from the result message's `structured_output` field.